The GitLab plugin for Claude Code is built on GitLab's official MCP API. Its listing in the Claude plugin marketplace says that this API is what gives the integration "reliable, native access to the platform." Through that route the plugin reaches GitLab repositories, merge requests, pipelines, issues and wikis for the person working in Claude Code.